**Q: Found `output-300k-2026-03-24` in a teammate's script. What is it, and which models does it work with?**

It's a beta header that allows up to 300k output tokens on the Message Batches API. It applies to batches, not to the synchronous Messages API limit. The supported models are Claude Haiku 5.5; Claude Opus 5.5, Claude Opus 5, Claude Opus 4.8, Claude Opus 4.7 and Claude Opus 4.6; and Claude Sonnet 5.5, Claude Sonnet 5 and Claude Sonnet 4.6. Claude Haiku 4.5 isn't among them, and its listed max output is 64K tokens. If the script targets a Haiku model and relies on this header, the model needs to be Claude Haiku 5.5.